**Does a user profile's `access_type` affect whether we can bill it?** *We relay Claude API access to our customers and have both kinds of profile.*

It does if Anthropic has limited your organization to billing customers, which Anthropic does to some organizations that pass Claude API access on. Under that limit, Linked billing (beta, part of Claude Platform OAuth) must cover every model request, and each request has to bill a linked user profile, the record in your organization that stands for a customer. Only profiles whose `access_type` is `passthrough` qualify. Bill an `application` profile, and the Claude API refuses the request with `linked_billing_required`. A model request that bills no profile at all gets that same refusal.